# How to Talk to Claude in a Language Other Than English

These steps apply to voice mode, the spoken-conversation feature of the Claude apps, as updated on July 23, 2026. That update was released in beta to all chat users on mobile, desktop and web, and Anthropic says it works best from a phone.

**1. Check the language list.** At the time of the update, the available languages included English, French, German, Hindi, Indonesian, Italian, Japanese, Korean, Portuguese (Brazilian), Spanish (Latin America) and Spanish (Spain). The languages are available on every plan, so a Free plan user has all of them.

**2. Open voice mode.** In the Claude mobile app, tap the sound wave icon.

**3. Make the switch yourself.** Claude does not automatically detect the language you are speaking. To move away from English, do one of the following:

- Tell Claude out loud to switch to your language.
- Select the language from the language picker in voice settings.

**4. Do not rely on an earlier setting.** The language has to be set specifically for voice mode, because previous language settings do not carry over.

**5. Change language later if you need to.** You can switch in the middle of a conversation.

Plan limits still apply in any language. The Free plan provides Claude Haiku and one connected tool in voice mode, and paid plans provide expanded models and all of your connected tools. Voice conversations count toward your regular usage limits.